**Q: When part numbers don't line up between systems, I assume Claude for Manufacturing's data-consolidate skill just fixes them automatically. Is that right?**

No. The data-consolidate skill applies nothing without your yes. When a key, such as a part number, lot or production work order, fails to match across systems, the skill classifies it into one of eight mismatch classes and proposes a correction. The correction then waits for your approval.

It also does more than tally failures. The skill's description says it "proposes the correction rather than reporting a count, applying nothing without a yes." So you get a class and a suggested fix for each unmatched key instead of a single number of failed matches. This fits the plugin's general rule, stated in its README, that every skill that would change something pauses first.